**Confluence Cloud v1 endpoints: `/settings`, `/theme` and `/restriction`**

`/rest/api/space/{key}/settings` accepts GET and PUT and holds a Confluence Cloud space's settings, such as `routeOverrideEnabled`. `/rest/api/space/{key}/theme` handles the space theme and accepts GET, PUT and DELETE. `/rest/api/content/{id}/restriction` accepts GET and PUT and covers page-level view and edit restrictions. All three are v1 endpoints listed in the confluence-api skill's endpoint reference in Anthropic's claude-tag-plugins repository.

```
GET/PUT        /rest/api/space/{key}/settings
GET/PUT/DELETE /rest/api/space/{key}/theme
GET/PUT        /rest/api/content/{id}/restriction
```